**Q: Our team has OpenTelemetry and tracing enabled for Claude Code. Do telemetry settings affect whether Code Mode works?**

They raise the version you need. Code Mode, the experimental Claude Code feature in which Claude writes JavaScript that makes its tool calls, has a base minimum of v2.1.323, but some telemetry settings require more. With feature-flag fetching turned off, or with OpenTelemetry events and metrics turned on, you need v2.1.329 or later. With tracing on, you need v2.1.333 or later. Because your team has tracing enabled, v2.1.333 is the minimum that applies to you. Run `claude --version` to compare your install against it.